# Forum reply: "My issuer is the same for both accounts. How do I pick one?"

> We use Claude Managed Agents with workload authorization grants (beta). Our issue tracker gives us `acme-prod` and `acme-sandbox` at one MCP URL, and both `wag` credentials show the same issuer.

The matching issuer is expected. It identifies your organization, so it's identical for every account you hold, and a single authorization server often has many accounts behind it. The field that separates them is `aud_tenant`, meaning "audience tenant": your account on the authorization server that receives the grant. With it set, that server can issue the token for the correct account.

Make one credential per account and put each in its own vault. With the `ant` CLI, the sandbox one looks like this (substitute your vault ID and URL):

```bash
ant beta:vaults:credentials create \
  --vault-id vlt_011CZkZDLs7fYzm1hXNPeRjv \
  --display-name Tickets \
  --auth '{type: wag, mcp_server_url: "https://mcp.example.com/mcp", scope: "tickets:read", aud_tenant: "acme-sandbox"}'
```

Use the `--auth` flag as shown, since some `ant` releases silently drop `scope` from standard input. Repeat with `acme-prod` in the other vault.

At session creation, reference just the vault for the account you want. A session uses one credential per server URL. The `wag` type gets no exemption when credentials overlap: duplicates in a vault and matches in several vaults follow the same rules as any other MCP credential.

Watch the formats too. `aud_tenant` must be printable ASCII without spaces, so `acme sandbox` is invalid, and `scope` takes OAuth scope values other than those Anthropic reserves.